**Filling in a model fact sheet for our wiki. For Claude Opus 4.6: modalities, context size, and which date goes under "knowledge"?**

Claude Opus 4.6 accepts text and images as input and returns text as output. Its context window is 1M tokens. For the knowledge field, record two dates, because they mean different things. The reliable knowledge cutoff is May 2025, the date through which the model's knowledge is most extensive and reliable. The training data cutoff is later, August 2025. If your template has room for only one, May 2025 is the date that tells readers how far they can best count on what Claude Opus 4.6 knows. Neither date matches the release date of February 5, 2026.